The bare form of the `managed-agents-onboard` command, part of the `claude-api` skill, runs an interview for Claude Managed Agents, Anthropic's hosted agent service:

```
/claude-api managed-agents-onboard
```

The interview announces three moves: the agent, then the environment it runs in, then a live test session (a session is one run of the agent). Its opening question asks the developer to describe the agent they want. This applies only when nothing follows the subcommand, since a URL or a quickstart name selects a different onboarding path.